# Questions from the person building the Binder Gauntlet container image

Binder Gauntlet's cluster guide (Route B, in Anthropic's anthropics/life-sciences repository) has Claude Code run binder design steps as Kubernetes Jobs from one container image. The guide marks the route as not yet run on a customer's cluster.

**Why do the weights go into the image?**
With weights baked in and inputs on the work volume, no step makes an outbound network call.

**Can the cluster enforce that?**
It can where the network plugin enforces NetworkPolicy. There, a default-deny egress policy on the namespace changes the absence of outbound calls from a property of the tools into a guarantee.

**What if a tool cannot find its weights, or starts downloading them?**
The likely cause is a weights path inside the image that differs from what `TOOLS.md` says, or a tool that defaults to fetching. `TOOLS.md` records what went into the image and how each tool is called. Correct it, and aim the tool's weights or cache variable at the baked-in path.

**What credentials do the pods hold?**
No pod has a service-account token and no secrets are mounted, since no step needs one. The identity that submits jobs is namespace-scoped and has no node access.

**What do `ErrImagePull` and `ImagePullBackOff` indicate?**
The image name is wrong, or the namespace cannot read the registry. Check the image line in `TOOLS.md` and add `imagePullSecrets` to both manifests.

**Why would writes under `/work` be denied?**
The troubleshooting table's likely cause is an image that runs as a non-root user while the fresh volume is owned by root. Setting `securityContext.fsGroup` to the image user's group, in both manifests, is the remedy.